Someone who receives a shared doc and wants their own exported copy does not need a particular access level for most docs, and does not need to belong to the sharer's organization. Anthropic announced this on December 2, 2026, under the headline "People you share Claude Docs with can now export them." The feature it describes is export for shared docs in Claude Docs.